**Prompt caching is already on for our nightly Claude API jobs. What's the next biggest saving that doesn't mean a weaker model?**

For unattended agent work, look at batch processing. It is the second-largest free lever after caching, where "free" means it lowers the bill without lowering output quality. Evaluation runs, backfills and scheduled jobs are the typical fits.

Batching takes 50% off every token in the request, cache reads and writes included, so keep caching on. Check that the jobs fit its constraints: results come back asynchronously within 24 hours, each request is single-shot with no tool loop in the middle, and Managed Agents sessions cannot use it.